Personal Finance, the Claude feature that links a user's financial accounts to Claude, is in beta and limited to the US. The supported plans are Pro, Max, and Ultra, while Free, Team, and Enterprise plans don't include it. It works on Claude on the web, Claude Desktop, Claude for iOS, and Claude for Android. Because the rollout is gradual, a person with an eligible plan in the US might not see it yet.